**Does anyone pay when Claude's reply stops midway?**

No one pays for the interrupted reply itself, but earlier completed work is treated differently. Take a request that your app bills to a customer's organization with Claude Platform OAuth linked billing (beta). Claude finishes a turn before a web search, and the reply after it is cut. The customer pays for the finished turn. The cut reply falls on neither your organization nor theirs. This rule covers replies that the Claude API ends with `linked_organization_billing_unavailable`.